**Worked Example: A Group Talk on Sleep Quality and Academic Performance**

In Claude Academy's research-to-presentation use case, a student group turns its paper into a talk using Claude.ai.

*Inputs.* The group uploads its research paper, any data files and the assignment rubric, all of which the workflow requires. Either the (+) button in the chat bar or a drag and drop into the chat box area adds the files.

*Prompt.* The request states that 4 presenters share 12 minutes before a mixed audience of professors and students. It asks Claude to extract the 3-4 most compelling findings, to build a narrative that moves from problem to insights to implications, and to design slides that simplify complex data without losing accuracy. It names two deliverables, a Canva slide deck outline and a speaker notes document.

*Output.* Claude returns a Canva presentation arranged by the themes it found in the data, with three design options to choose from. Its visualizations highlight unexpected correlations, such as connecting sleep quality's 0.4 GPA impact to a 2.5x depression increase. A DOCX speaking script accompanies the deck, divides the content logically among the presenters and opens in Word for personal edits.

*Follow-up.* One slide fails to communicate, so the group names it, says what it should convey and asks for alternatives:

> Slide 7 feels cluttered and the data visualization isn't clear. Here's what I want to communicate: [your idea]. Can you suggest three different visual approaches? I'll pick the one that fits best.

The bracketed placeholder is where the presenters write the message that the slide has to carry.